**`"drop_block"` does not clean stored history**

`prefix_mismatch_behavior: "drop_block"` (Claude API, beta `thinking-binding-controls-2026-08-01`) lets a request succeed by dropping `thinking` blocks whose preceding conversation changed. Those blocks remain in the history the application stores. For that reason the setting is the wrong tool after removing a secret, personal data or injected text from a conversation: the affected thinking has to be stripped by hand and left out afterwards. Hand stripping is likewise the remedy where the setting cannot be sent and where thinking is off.